**Q: What can I call on a running TypeScript Agent SDK query to interrupt it, undo file edits, stop a task or shut it down? And do I `await` the shutdown?**

The `Query` object that `query()` returns has these control methods:

```typescript
interrupt(): Promise<SDKControlInterruptResponse | undefined>;
rewindFiles(
  userMessageId: string,
  options?: { dryRun?: boolean }
): Promise<RewindFilesResult>;
streamInput(stream: AsyncIterable<SDKUserMessage>): Promise<void>;
stopTask(taskId: string): Promise<void>;
backgroundTasks(toolUseId?: string): Promise<boolean>;
close(): void;
```

`close()` returns `void` rather than a Promise, so there is nothing to await. `interrupt()` is only available in streaming input mode, and it resolves `undefined` on CLIs before v2.1.205. `rewindFiles()` restores files to their state at the given user message, requires `enableFileCheckpointing: true`, and previews the changes when passed `{ dryRun: true }`. `backgroundTasks()` takes an optional tool use ID and resolves to a boolean.